**Is there anything in Claude's marketplace that can help me find someone to teach me golf? I've only just started playing.**

Yes. PGA – Play Golf is an app listed among the plugins in the Claude marketplace, under the tagline "Find a golf coach". It helps you find a PGA of America Golf Professional who can give you personalized coaching. The match takes four things into account: your goals, your skill level, your location and your schedule. Since skill level is one of those criteria, being new to the game is part of what the search for a coach considers. The listing for PGA – Play Golf includes an "Add to Claude" link.